**Finding out when a Claude model is scheduled to retire**

A developer planning a move away from an older model can read the planned retirement date from the Claude API. Calling the beta List Models endpoint, `GET /v1/models`, returns one entry per model, and the date appears as an RFC 3339 datetime in `retires_at`. An `active` model has `null` there, and so does any model with no retirement on the schedule. Because the schedule may be revised until the model actually retires, a value saved earlier can differ from what `retires_at` reports later.